**Decision guide: is Claude's enterprise-managed authorization an option for your organization?**

Enterprise-managed authorization is a Claude feature for IT staff and admins that hands out MCP connectors through an identity provider (IdP), the service that manages an organization's sign-ins, groups and roles. The questions below reflect its status in Anthropic's announcement of June 18, 2026.

*Which plan are you on?* The beta covers two account types, Team and Enterprise.

*Have you applied?* Being on an eligible plan is one condition, and an application is another. Anthropic says that you need to apply for access to the beta.

*Which identity provider do you use?* Support begins with Okta.

*Do your IdP groups match the people who should get each connector?* This matters because teams receive access through their existing IdP groups and roles. The admin gives one authorization per connector, and the teams covered by it see that connector ready when they first open Claude.

*Should personal accounts stay out of work tools?* If so, an admin can make the identity provider the only path for a connector. Anthropic's wording is that you can "require that a connector only ever connects through the IdP, which keeps personal accounts out of work tools." The restriction is something an admin chooses to require, in addition to provisioning the connector.

An organization on Team or Enterprise that uses Okta matches the announced plans and provider, and its next step is to apply.